After speeding up the live view in a subtitle-translation service, a developer notices that some subtitle files passed to the save tool end halfway through a line, and a few are not valid JSON at all.

The cause is `eager_input_streaming: true` on the tool. This setting makes the Claude API stream tool input without buffering, and without buffering the API does not validate or coerce the parameter. The accumulated `partial_json`, meaning the input fragments joined together, can fail in two ways. It can be cut off mid-parameter when the response reaches `max_tokens`, or it can be invalid JSON that the model emitted.

The client covers both cases by validating the parsed input against the tool's schema and running tools only when `stop_reason == "tool_use"`. On Claude Opus 5.6 and Claude Sonnet 5.6, a tool that also sets `strict: true` is still checked, and its input can arrive all at once at the end.